"I entered the key an hour ago," the sales operations manager tells Priya, yet Claude still can't reach the CRM from Slack. Priya had sent him a Claude Tag setup link, which lets a teammate submit a service's secret without handing it to the admin.

Nothing is broken. A credential submitted through a setup link waits for approval and becomes active only once it is approved. To finish the job, Priya does the following:

1. She opens admin settings on claude.ai and goes to the **Requests** tab, found under **Notifications** or the bell at the top. In Enterprise organizations that have **Home**, the tab is under **Home**.
2. She clicks **Review** on the **Approval needed** row.
3. She clicks **Approve**, or **Reject** if the submission shouldn't be used.

Until she approves it, Claude can't use the credential in any channel.